A podcast production tool uses Claude to pull quotes from a dozen transcripts. Its developer invented fake loading messages ("Still working...") that rotate on a timer, and wants real ones instead. Progress updates, the brief notes that Claude writes between tool calls on models such as `claude-sonnet-5-5`, can replace them. Two things turn on their text in the Messages API. First, set `thinking.display` to `"updates"`. Second, send the beta `thinking-display-updates-2026-08-18`. The display setting is in beta, so the beta goes with every request in the agent loop, including the ones that return tool results, and not only the first. In the Python SDK, these two arguments go to `client.beta.messages.create`:

```python
thinking={"type": "adaptive", "display": "updates"},
betas=["thinking-display-updates-2026-08-18"],
```